**Is AWS support one package name across all the Anthropic SDKs? I'm scripting installs for Claude Platform on AWS outside of Python and Java.**

No, each ecosystem has its own command, and some need more than one package. The SDK client for Claude Platform on AWS is in beta.

```bash
# TypeScript
npm install @anthropic-ai/aws-sdk

# C#
dotnet add package Anthropic.Aws

# Go
go get github.com/anthropics/anthropic-sdk-go/v2/aws

# PHP
composer require anthropic-ai/sdk aws/aws-sdk-php

# Ruby
gem install anthropic aws-sdk-core

# Rust
cargo add anthropic --features aws
cargo add tokio --features macros,rt-multi-thread
```

TypeScript, C# and Go each install a single AWS-specific target. PHP pairs `anthropic-ai/sdk` with `aws/aws-sdk-php`, and Ruby pairs `anthropic` with `aws-sdk-core`. Rust turns on the `aws` feature of the `anthropic` crate and adds `tokio` with the `macros` and `rt-multi-thread` features.